Enabling outbound web identity federation is a one-time setup step for each AWS account that has not yet used Claude Platform on AWS. It must be done before the account sends its first request. If the step is skipped, every request fails with a federation error. Amazon Bedrock has no such requirement, so teams migrating from Bedrock to Claude Platform on AWS can overlook it.